**Q: I'm comparing outputs from one specific model in Claude Code. If my account can't use it, I want an error, not a substitute. How?**

Two steps are needed. First, set `CLAUDE_CODE_DISABLE_MODEL_ACCESS_FALLBACK=1`:

```bash
export CLAUDE_CODE_DISABLE_MODEL_ACCESS_FALLBACK=1
claude
```

Second, remove any fallback model chain you configured. That means leaving off the `--fallback-model` flag and deleting `fallbackModel` from your settings.

Without these changes, Claude Code can retry on another model when the provider refuses the one you asked for, even with no chain configured, and it shows `Switched to <fallback> because <model> is not available`. With the variable set and the chain gone, a request for a model that isn't available to your account fails instead.